An IT administrator, Dele, configures an agent host for his operations team. He wants a person to approve certain tool calls, and he is unsure how much weight the descriptive labels on MCP tools should carry when deciding what needs a human's sign-off.

The Model Context Protocol community is still working on this. The MCP Tool Annotations Interest Group's charter names, as an open question, how tool annotations (hints such as `destructiveHint` and `readOnlyHint`) should interact with trust, security, and human-in-the-loop requirements. A related draft on its agenda is SEP-1913, Trust and Sensitivity Annotations, a topic that spans the interests of both this group and the Security Interest Group. Since the group gathers use cases from host applications as well as server and client authors, Dele's approval scenario fits its remit. Its recommendations are not binding; the specification changes only through SEPs.